At the maximum of 2 certificate authorities (CAs) on an MCP tunnel in Claude Enterprise, claude.ai shows "Limit of 2 certificates reached", or setup fails. Expiry doesn't free a slot, because only revoked CA certificates stop counting. The procedure for revoking a CA that is no longer in use belongs to the topic called Setup repairs, which also covers how to run setup again.